Marta inherited an old writing tool whose streaming code assumes that every reply from Claude is one run of text. It was written for Text Completions. She is moving it to Messages and had planned to change little beyond the request itself.

The response handler needs work too. A reference answer in the Claude Cookbook's retrieval augmented generation guide, published July 2, 2024, stated the key difference: Messages streaming responses can contain multiple content blocks of varying types, which makes them more complex than Text Completions streaming. A content block is one part of the response, such as text or a tool use.

Her new handler should expect several blocks and check what type each one is. For reading the streamed text in Python, another reference answer in that guide named the `client.messages.stream()` method and a `for` loop over `stream.text_stream`.